**Troubleshooting: a streaming feature is missing from the Anthropic Ruby SDK**

When a streaming feature cannot be found in a Ruby project, compare the installed SDK version with the release that added the feature.

**No token estimates while thinking streams.** Estimated tokens in thinking block deltas come from the thinking-token-count beta, which version 1.43.0 (2026-05-21) added. The numbers are estimates, and they apply when streaming.

**No support for `system.message` events.** The client gained these streaming events in 1.50.0 (2026-06-24). Version 1.44.0 (2026-05-28) is not enough, although it added mid-conversation system blocks and `usage.output_tokens_details`.

**No event deltas in Claude Managed Agents.** Event delta streaming was added in 1.53.0 (2026-06-30). The same release brought agent overrides, reverse pagination, vault credential injection scoping, and agent and deployment webhook events.

**Event deltas are supported, but threads delta streaming is not.** Threads delta streaming was a separate addition in 1.57.0 (2026-07-22), released with Managed Agents model effort and initial session events.

**No helper for accumulating `agent.message` previews.** The session delta accumulator shipped in 1.56.0 (2026-07-16), the release that also added support for MCP (Model Context Protocol) Tunnels. It was not part of the earlier helper release, 1.41.0 (2026-05-13), which added MCP helpers and support for the cache diagnostics beta.

Version 1.57.0 is the first release that follows all five additions.